**Q: I'm building an MCP server that sometimes needs to ask the user something halfway through a task. Does Claude Code support that?**

It has since version 2.1.76, under the name MCP elicitation. Elicitation lets an MCP server request structured input in the middle of a task, and Claude Code presents the request as an interactive dialog containing either form fields or a browser URL. Two hooks came with the feature in the same release, `Elicitation` and `ElicitationResult`. They can intercept responses and override them before they are sent back, which lets a hook step in between the dialog and the server.